# Handover note to the next Owner managing Inference hooks

You now hold the `organization:manage` permission, which only Owners and Primary owners have, so the Inference hooks page in our Claude Enterprise organization is yours. Inference hooks route traffic to our AI security server for an allow or deny verdict.

**What gets sent.** Four switches choose the traffic. Prompts (**Check prompts and tool calls**) and tool calls (**Validate tool calls**) are checked by default. **Check files**, a beta feature, and **Send file content** begin off. All four are silent while **Enforce verdicts** is off.

**The main control.** Switching on **Enforce verdicts** brings up a dialog that repeats the failure handling choice; read it, because a freshly saved endpoint defaults to **Allow the request**. To watch verdicts on real traffic without blocking anyone, pick **Shadow mode** under **Mode** first. Switching enforcement off ends every check but preserves the configuration.

**Saving is not uniform.**

- The check switches ask you to confirm, then save by themselves.
- **Mode** and **Files over the limit** save the instant you select an option.
- **Prompt verdict timeout (ms)** waits for **Save changes**.
- **File verdict timeout (ms)** and **Largest file size (MB)** accept **Save changes** or Enter, and **Discard** cancels the edit.

**Missing file settings.** Organizations on a HIPAA-ready Enterprise plan, plus a few other organization types, don't see the file settings and can't turn off **Check prompts and tool calls**. A move to that plan drops existing file checks, and the settings page gives no notice of it.